In the `breakdown-diagnosis` skill of Claude for Manufacturing, `safety_flagged` marks whether a machine failure has a safety implication. When the evidence shows none of the skill's listed triggers, such as a defeated guard or stored energy, the flag is false and `safety_reason` says "none of the safety triggers shown". The skill gives Claude two prohibitions: never set the flag on a feeling, and never leave it off because the diagnosis is uncertain. An uncertain stored-energy hazard counts as a safety implication.